Kwame is studying screenshots in a Claude Academy tutorial on testing MCP servers. One picture shows a page with the status "Disconnected" and a button on the left, and he wants to understand what that step did before he tries it on his own library-catalog server.

The picture shows version 1 of the MCP Inspector, the browser-based tester in the Python MCP SDK, and the tutorial was written for that older version. When a developer first opened version 1, a "Connect" button appeared on the left side. Clicking it started the MCP server and loaded its tools.

Kwame's own screen will look different, because `mcp dev mcp_server.py` now starts version 2, which needs Node.js 22.19 or later. There he turns on the switch on his server's card instead of clicking "Connect".